A `ccpool_` ID identifies a restricted runner pool in Claude Tag, whose API is in beta and open to Claude Enterprise organizations only. When a Slack channel or workspace stores such a pool, its Terraform resource has to carry that same ID in the `environment_id` setting. You can look the value up through the data source for that channel (`anthropic_beta_claude_tag_slack_channel`) or workspace (`anthropic_beta_claude_tag_slack_workspace`), which returns it as `settings.environment_id`. Leaving `environment_id` out isn't an option here, because Terraform would try to clear it and the apply would fail.